`amount` on `/v1/organizations/analytics/cost`, in Claude Platform's beta Usage and Cost Analytics API, is cost after discounts and before credits. The neighbouring `list_amount` gives the list price. Both are decimal strings denominated in cents, so `"2500"` stands for $25. Neither field is the billed figure. Months that have already closed can still be revised in this data, and the invoice is the place to look for what was billed.